**Q: A colleague told me 89% of financial firms already use generative AI, and said the number comes from Anthropic's finance guide. Is that right?**

No, your colleague has swapped two figures. Anthropic's guide "Claude for the financial industry" cites a 2026 NVIDIA survey, which found that 61% of financial services firms were using or assessing generative AI. The 89% figure measures something else: the share reporting that AI had increased revenue while lowering costs. Two further details matter when you repeat these numbers. The 61% combines firms that were using generative AI with firms that were assessing it, so it is not a count of current users alone. Both results also belong to NVIDIA's survey, which Anthropic quotes in the guide's foreword.